A developer who wants to build a Claude Code plugin may need to create several kinds of component: agents, commands, hooks and MCP integrations. There is also the question of how to lay out the plugin itself. One listing in the claude.com plugin marketplace addresses these needs together, with skills for creating each kind of component and guidance on plugin structure. That listing is plugin-dev, whose full name is the Plugin Developer Toolkit.